After a design sprint on Zoom, Noor opens the cloud recording hoping to review what each of the four small teams sketched, and finds only the opening and closing discussions. The Zoom plugin's breakout rooms reference lists the recording limits that explain this. Cloud recording records only the main session, so nothing from the breakout rooms appears in it. Local recording records only the room the person recording is in. A host cannot record breakout rooms they are not in, so Noor, as host, could not have captured all four teams from one seat. To get footage of every team next time, each room needs someone present in it making a local recording.